`mcp_oauth` names a kind of vault credential that you can configure with the Anthropic Terraform provider (beta), through its `anthropic_beta_vault_credential` resource. Where the service supports OAuth, an `mcp_oauth` credential with a refresh token is the one to prefer over a long-lived static token. Its `mcp_server_url` must still be the same URL as the agent's `mcp_servers` entry, because the API matches credentials to MCP servers by URL alone.